`disableSkillShellExecution` is a Claude Code setting that was added in version 2.1.91 on April 2, 2026. It disables inline shell execution. Although its name mentions only skills, the setting reaches three places: skills, custom slash commands and plugin commands all lose inline shell execution when it is used.